A contact ends up labeled Unknown in a stakeholder map when two kinds of evidence are both missing. The preferred evidence is persona data from Spark, a research source used by the plugin. Without it, Claude falls back on inference from how the person engages and how recent their activity is, and with no activity data at all, it uses the Unknown label. This fallback chain comes from the `generate-account-plan` command in the Common Room plugin, found in anthropics/knowledge-work-plugins.